The comment helper `scripts/comment.py`, part of the docx skill in Anthropic's anthropics/skills repository, has two modes. Directory mode runs against a Word document that has already been unpacked into a folder. The other, `.docx`-direct mode, takes the .docx file itself. The skill tells Claude to choose directory mode when it will also edit `document.xml`, for instance to place comment markers, since that saves an unzip/rezip cycle, and to use direct mode otherwise.

```bash
# directory mode
python scripts/comment.py unpacked/ "Fees & expenses cap is too low"
# .docx-direct mode
python scripts/comment.py contract.docx "This cap is too low" -o annotated.docx
```